The learning and development lead at a pension manager notices that staff mostly use their new chat tool to write messages and look things up. She wonders whether that is typical and what progress would look like.

It is the usual starting point, according to Anthropic's guide "The AI Investment Firm". Most firms begin by giving employees a chat assistant, which they can use for drafting emails or doing research. The guide says the firms that move up its maturity ladder do two further things: they connect Claude to the systems their teams use, and they trust it with more complex work. Employees change along the way as well. They build fluency, going from using Claude on single tasks to running several workflows in parallel. She can use that range to describe where her colleagues are now and where their skills could head.